**Declaring how widely an MCP prompt list may be cached**

In HTTP, the headers `Cache-Control: public` and `Cache-Control: private` set the scope of a cached response. The Model Context Protocol (MCP), in specification 2026-07-28, offers an analogous choice for the result of `prompts/list`: the server states the intended cache scope as either `"public"` or `"private"`. A server cannot omit this declaration, because the field that holds it, `cacheScope`, is required in `ListPromptsResult`.

```json
{
  "resultType": "complete",
  "prompts": [{ "name": "code_review" }],
  "ttlMs": 600000,
  "cacheScope": "private"
}
```